**Questions and answers on the scope of the Ordinal connector for Claude**

*Who is it meant for?*
It is aimed at B2B (business-to-business) teams. The Claude marketplace presents the connector as a way to create, schedule and measure LinkedIn content, and its listing describes Ordinal as the LinkedIn-first social media platform for such teams.

*Does LinkedIn-first mean LinkedIn only?*
No. Claude can draft and schedule LinkedIn posts through the connector, and it can do the same for X, Instagram, TikTok and YouTube Shorts.

*Can posts include media?*
Yes, both images and video. A file can be uploaded from a URL or from the user's computer. Among the listed tools are `ordinal_create_post`, `ordinal_create_upload` and `ordinal_get_upload`.

*How does Claude get into Ordinal?*
Sign-in happens through the user's own Ordinal account.

*Which workspaces can Claude touch?*
Only those that the user already has access to in Ordinal.

*Can Claude answer people on LinkedIn?*
The connector can triage LinkedIn comments and @mentions and then reply or react from connected accounts. One limit applies: comment and mention monitoring for LinkedIn is available only on workspaces where it is enabled. The monitoring tools are `ordinal_list_linkedin_monitoring_posts`, `ordinal_list_linkedin_monitoring_comments` and `ordinal_list_linkedin_monitoring_mentions`, and `ordinal_get_linkedin_mention` is also listed.